# Worked example: finishing MCP Inspector OAuth from a remote VM

A script on a remote VM needs to list the tools of `https://api.example/mcp`, but a person has to sign in through a browser first. The MCP Inspector CLI splits the job into a handoff and a wait.

**Precondition.** A web Inspector is already running on the VM with a known `MCP_INSPECTOR_API_TOKEN`, and the same value is exported in the shell that runs the commands below.

**Step 1: produce the handoff.**

```bash
mcp-inspector --cli --server-url https://api.example/mcp --print-handoff
```

The CLI prints a JSON block for that server URL and exits. Its four fields are `deepLink`, `portForwardCmd`, `oauthStatePath` and `apiToken`, which together are everything that a remote script needs to drive the browser side. Opening the `deepLink` takes the browser directly to a connected Inspector. If the shell lacks the matching `MCP_INSPECTOR_API_TOKEN`, the link is built with no `autoConnect` token and the web client rejects it.

**Step 2: wait for the login and make the call.**

```bash
mcp-inspector --cli --transport http --server-url https://api.example/mcp \
  --wait-for-auth 120 --method tools/list
```

`--wait-for-auth <sec>` is the flag for the period after a login has been handed to a human. It polls the state file until a token for `--server-url` appears and then injects that token.

**Two outcomes.** Suppose the person finishes consent after 40 seconds. The token lands, the CLI picks it up, and `tools/list` runs with it. Suppose instead that nobody completes the login within 120 seconds. The command times out and exits with code `3`, reported as `auth_wait_timeout`.